**`--load-churn-calls` in a worked example**

`--load-churn-calls` sets how many calls a worker makes on one session before disconnecting and reconnecting, in an MCP Inspector load run with `--load-churn` (HTTP and SSE only). In the command below, `--load-concurrency 20` supplies 20 workers, `--load-duration 30` runs for 30 seconds, and each worker opens a new session after every 5 calls of the `search` tool:

```bash
mcp-inspector --cli https://example.com/mcp --method tools/call --tool-name search \
  --tool-arg query=mcp --load --load-concurrency 20 --load-duration 30 \
  --load-churn --load-churn-calls 5
```